**Q: Our Zoom Video SDK app joins sessions fine everywhere except iOS, where we get an auth failure on join. Same backend for all clients. Where do I start looking?**

Start with two comparisons between the failing platform and the working ones. The Video SDK Token Contract Test Spec, part of the partner-built Zoom plugin in Anthropic's knowledge-work-plugins repository, lists this symptom in its failure diagnostics as `join failed/auth` on one platform only. Its advice is to compare claim payload handling and SDK version differences.

In this case that means comparing how the token's claim payload is handled for iOS against the other clients, and checking how the SDK versions differ. The diagnostic is written for the situation where a single platform fails, whichever one it is.